Does a remote Model Context Protocol (MCP) server need a particular transport before Claude's Messages API can use it? Either SSE or Streamable HTTP will do. The stricter rule concerns the address: it cannot be left out, and its first characters have to be `https://`, as in `https://example-server.modelcontextprotocol.io/sse`. That address goes in the `url` property of the server's entry in `mcp_servers`, the array of server definitions for the MCP connector, which is in beta.